**The setup component during `helm upgrade`**

The setup component of Anthropic's MCP tunnel Helm chart (Claude Platform, research preview) stays idle on upgrades unless forced. Token rotation with programmatic access therefore has two parts: increment `tunnel.tokenVersion` in `values.yaml`, and add the force flag.

```bash
helm upgrade mcp-tunnel \
  oci://us-docker.pkg.dev/anthropic-public-registry/charts/mcp-tunnel \
  --version 2.1.0 \
  -n mcp-tunnel \
  -f values.yaml \
  --set setup.force=true
```

Because this component authenticates with Workload Identity Federation, the process leaves no API token to revoke.